CONTRIBUTING-skills.md, the template in Anthropic's single-agent-loop-kit repository for agents with many contributing teams, attaches three eval conditions to every new skill:

```markdown
- [ ] It ships with its own eval, in the same folder or linked from it.
- [ ] It was tested with and without the skill, and the score is better with it.
- [ ] The shared end-to-end eval was run and did not get worse.
```

A skill that misses any of the three is not ready for review.